A game studio keeps all of its Claude Code plugins in one catalog. The mobile team complains about scrolling past console build tools, and Marco, who maintains the catalog, wants each team to see only its own plugins. He has tried to think of a label he could attach to each plugin to hide it from the others.

Claude Code marketplaces don't filter by user. Entries in `marketplace.json`, the catalog file, carry no audience field, so everyone who adds a marketplace sees the whole catalog. The workable option is to host separate marketplaces for separate audiences. Marco can split the catalog into one marketplace for mobile and one for console, each with its own `marketplace.json`, and send each team the add command for its own. For a GitHub-hosted marketplace the command has this form:

```
/plugin marketplace add your-org/your-marketplace
```